Not all scheduled work that runs in the cloud is equally visible to a Claude Enterprise organization. What matters is the kind of task. If it is a Claude Code cloud scheduled task, most of its runs are left out, though a run belonging to a project in the new projects experience can still show up. If it is a Cowork scheduled task, its cloud runs are included. These rules describe the Compliance API's remote session list.